**Q: My policy team asked for a sample of what our deny statement should look like once Anthropic is allowed in for EFS storage. Got one?**

Here is an example resource control policy (RCP) statement for customer-owned storage in Enterprise Frontier Safeguards (EFS, beta):

```json
{
  "Sid": "EnforceOrgIdentities",
  "Effect": "Deny",
  "Principal": "*",
  "Action": ["sts:*", "s3:*", "kms:*"],
  "Resource": "*",
  "Condition": {
    "StringNotEqualsIfExists": {
      "aws:PrincipalOrgID": "o-exampleorgid",
      "aws:PrincipalAccount": "804820989669"
    },
    "BoolIfExists": { "aws:PrincipalIsAWSService": "false" }
  }
}
```

The new part is the `aws:PrincipalAccount` line next to the organization ID. When your statement already lists accounts under that key, put `804820989669` in the existing list and don't add a second line. Tell the team about the scope as well: the line exempts every principal in Anthropic's AWS account, for every action and resource that the statement covers.